**How to tune an agent in Agent Battle**

In Agent Battle, the Claude Managed Agents workshop in Anthropic's `anthropics/cwc-workshops` repository, you configure an agent (model, system prompt, skills and MCP tools) that drives a Minecraft bot. These steps assume that setup has finished and that you are in the `agent-battle/` directory.

1. **Open `my_agent.py`.** Find the `AGENT = dict(...)` block and write `system`, the system prompt. The workshop README describes this block as the participant's whole interface.

2. **Decide about the mining skill.** It lives in `skills/` and is opt-in, so using it is your choice. The README calls it a lever.

3. **Get quick feedback.** This command takes about 30 to 60 seconds:

   ```bash
   python3 my_agent.py --eval
   ```

   It scores your configuration on single-turn decision probes and reports which ones it gets wrong, with no Minecraft run. The `--eval` probes are kept in `harness/`, alongside logging, `verify.py` and a Messages-API reference.

4. **Do a full run.**

   ```bash
   python3 my_agent.py
   ```

   Every run lasts 5 minutes and posts to the leaderboard. If setup said it created `.venv/`, run `source .venv/bin/activate` first in any new terminal, or `python3` won't see the installed dependencies.

5. **Watch and repeat.** Open `http://localhost:8088/view` for the bot's first-person camera, live diamond counter and inventory. Run as often as you like, since only your best 5-minute run counts and runs don't sum. Most diamonds wins, and fewest tokens breaks ties.